Plan is the second stage of the assess-plan-execute-sustain framework used by the change-request skill in Anthropic's Operations plugin. It has four components. The communication plan answers who, what, when and how. The training plan identifies what skills are needed and how to deliver them. The support plan covers the help desk, champions and FAQs. The last component is a timeline with milestones.